Mei designs interfaces for an AI tool and faces a choice: show users a finished result at the end, or let them watch and steer as it is put together. She is curious how others have thought about it.

n8n was considering the same question for its AI Workflow Builder, the chat tool powered by Claude that assembles automations from nodes. The version described in the Claude customer case study on n8n presented a completed workflow at the end. The team was exploring whether building node-by-node or subgraph-by-subgraph might offer a tighter feedback loop during creation. That approach mirrors how experienced users construct automations, and it could let users shape a workflow as it takes form. At the time of the case study this was an exploration and had not been described as a shipped feature.